**`mock.store`**

`mock.store` is a ready-made mock in the `claude-code/testing` kit for Claude Code mods. It answers the mod's `$.store` calls from a store seeded with the entries you give it:

```typescript
mock.store(on, { count: 7 })
```

Here the store begins with `count` set to `7`, and `on` is the test function's stub-registering argument. The call returns nothing, so it gives you no handle for inspecting saved data. A test that needs to verify what the mod saved must write the two `store` stubs by hand instead.